**Q: I put `export OTEL_RESOURCE_ATTRIBUTES="department=engineering"` in my cloud environment's setup script, but the department label never appears in Claude Code telemetry. What am I missing?**

The setup script can't pass that value along. It is a separate Bash script that finishes before Claude Code launches, and whatever it exports disappears when it ends. Set `OTEL_RESOURCE_ATTRIBUTES` wherever the other `OTEL_*` variables for those cloud sessions are defined: the cloud environment's variables, or the `env` block of server-managed settings (which doesn't configure Claude Tag sessions). The server-managed form is:

```json
{
  "env": {
    "OTEL_RESOURCE_ATTRIBUTES": "department=engineering"
  }
}
```

Write multiple attributes as comma-separated key=value pairs.